`stream=True` is the argument that enables streaming on the tool runner in Claude's Python SDK. The tool runner is a beta helper that executes your tools automatically when Claude calls them. Pass the flag to `client.beta.messages.tool_runner()`, and iterating the runner then yields `BetaMessageStream` objects. Here `calculate_sum` is a tool you have defined elsewhere:

```python
client = anthropic.Anthropic()
runner = client.beta.messages.tool_runner(
    model="claude-opus-5-6",
    max_tokens=1024,
    tools=[calculate_sum],
    messages=[{"role": "user", "content": "What is 15 + 27?"}],
    stream=True,
)
```